Rohan maintains a Java customer-support bot that sends the same long product manual to Claude with every question. His team has been deciding by hand which parts of each request to mark for caching, and he would rather set caching once for the whole request. He also wants to try claude-sonnet-4-6.

Version 2.15.0 of the Anthropic Java SDK, released on 2026-02-19, covered both wishes. It added top-level cache control, also called automatic caching, and it added the claude-sonnet-4-6 model. The client gained a connection pooling option in the same release, which is worth a look for a bot with steady traffic.

His build is pinned to 2.14.0, so the step is to raise the dependency to at least 2.15.0. One caution applies: 2.15.0 also deprecated haiku-3, so Rohan should search his code for any calls that still use that model.